Skills over MCP, Anthropic's beta feature that lets an MCP server deliver skills alongside its tools, can load those skills in Claude Code without a prompt in two modes. In auto mode, which is the default, and in bypass mode, a server's skill can load without asking, even after the skill changes. The exception is when an ask rule or the connector's Ask setting applies.